**When an admin removes the default model on Bedrock or Vertex AI**

Losing access to the default model through an admin's change once made a Claude Code session fail on Bedrock or Vertex AI. The fix was to move to an older model in the same tier that was still available, with titles and summaries of sessions following along. Models unavailable to the account were also remembered for as long as a day by the start-up model checks on those two providers. Both improvements shipped on September 29, 2026 in Claude Code 2.1.285.